Leasing season keeps Tomás, a property manager, busy preparing paperwork for new tenants. He wants to know whether Claude could be connected to tools for creating, finding and changing what he sends out through Docusign.

The Docusign plugin for Claude, found in the Claude marketplace, includes nine envelope and template tools. Sorted by the verb that starts each name, they are:

- get: `getEnvelopes`, `getEnvelope`, `getTemplates`
- resolve: `resolveEnvelopeSendMethod`
- create: `createEnvelope`, `createEnvelopeWithDocuments`
- update: `updateEnvelope`, `updateEnvelopeTabs`
- list: `listEnvelopeDocuments`

Eight of these names contain "Envelope", and `getTemplates` is the one that refers to templates. Tomás's three tasks line up with the verbs: two names start with "create", two with "update", and the "get" and "list" names point to lookups. He can add the plugin with the "Add to Claude" button at claude.com/marketplace/plugins/docusign.